`qty_found` is a required field in the claude-for-manufacturing plugin's NCR contract, typed number or null and paired with `uom`. It records how many nonconforming parts were found. If the underlying record gives no count, the value is null and a number is never filled in. In that case `qty_found_reason` becomes required and says what the record holds instead, as in the contract's example: "NCR-2026-0141 records no count; its only figure is one measurement in free text".